After editing a carrier demo, a QA engineer wants to replay the same sample conversations without retyping them. Anthropic's anthropics/commerce-agents repository has a script for this, `scripts/smoke_chat.py`, which runs the turns listed in the telecom example's README.

```bash
scripts/smoke_chat.py --vertical telecom
scripts/smoke_chat.py --vertical telecom --merchant
```

The first form runs three storefront turns: a side-by-side plan comparison, an upgrade eligibility question, and a switch to the Unlimited plan. Adding `--merchant` runs the five portal turns: churn by plan, a staged retention campaign, "That's fine — apply it.", a device restock, and a breakdown of net adds.

One detail matters when he reads the portal results. The third turn applies nothing until the change is approved on its card, and the last two turns follow that approval.